**Q: Vylo plugin for Claude: which tools does it expose?**

Eight. Vylo, the meeting-memory product that records meetings and writes English notes across 18+ Indian languages, lists these tools on its Claude marketplace page:

- `get_call_summaries`
- `get_capabilities`
- `get_transcript`
- `list_calls`
- `list_commitments`
- `list_folders`
- `list_team`
- `list_people`

Three of the names begin with `get_` and five begin with `list_`. That matches how Vylo describes the connection: it is read-only, so Claude can see your meetings, summaries and transcripts but can change nothing.